Properties, jobs, tasks, inspections and contacts can all be connected to Claude through a single plugin in the Claude marketplace. That plugin's listing gives these five as included in the connected data and indicates that there is more beyond them, without naming the rest. The plugin that makes this connection is PropertyMe.